# Troubleshooting: adding a Google Cloud KMS key to Claude

These entries cover problems in setting up a customer-managed encryption key (CMEK), a Cloud KMS key in your own project that protects Claude data.

### Claude Platform shows "Connection failed"

Clicking **Verify** beside a key in the Claude Console's **Encryption keys** list gives one of two results: **Connected** for a pass, **Connection failed** otherwise. One thing to inspect is the key's labels. The check can't pass unless `anthropic-org-<ORGANIZATION_UUID>` is present and set to `true`, with the Anthropic organization ID in lowercase letters. Add it like this:

```bash
gcloud kms keys update <your-key-name> \
  --project=<your-project-id> \
  --location=<region> \
  --keyring=<your-keyring-name> \
  --update-labels=anthropic-org-<ORGANIZATION_UUID>=true
```

Your other labels survive the update. Take the project, location, key ring and key name from the key's full resource name.

### Claude Enterprise seems to be waiting

After you click **Add** in claude.ai, allow as long as 30 seconds for the check. Success reads **Encryption key configured.**, after which you click **Done**, and the key covers data written from that point forward. Failure reads **The encryption key couldn't be added.** In that case, find the cause and try again.

### A workspace has no "Encryption key" setting

This applies to Claude Platform organizations with legacy zero data retention (Legacy ZDR). After choosing the workspace on the Data retention page, select **Standard data retention**, which makes **Encryption key** visible. Once you pick the key and click **Save**, click **Accept** on the data retention terms.